A bicycle repair helper reads the first piece of each Claude response as the answer, and a side panel shows what the model says between parts lookups. It was built on Claude Opus 4.8 and is moving to Claude Opus 5.6.

On Claude Opus 5.6, thinking is always on. Messages API code coming from Claude Opus 5, 4.8, 4.7, 4.6, 4.5, 4.1, Claude Sonnet 5.5, or Claude Sonnet 5 has to handle thinking blocks, the response blocks for the model's reasoning, in every response. It also has to budget for their tokens, because thinking counts toward `max_tokens` and a low limit can cut off a long turn.

The side panel needs one more change. An app that shows thinking, or the text between tool calls, should ask for summaries with `display`. That field is `display_` in Ruby and `Display` in C# and Go.